# Briefing for a claude.ai Owner: helping with an MCP tunnel's own certificates

As an Owner or Primary Owner of a Claude Enterprise organization, you do the claude.ai steps while an engineer deploys the MCP tunnel stack to Kubernetes. The stack's proxy needs a server certificate from a certificate authority (CA) that the tunnel trusts. When the engineer supplies the certificates, through "Your own CA" or "Your own server certificate", expect these conversations.

**An existing setup token.** A setup token lets the stack's setup component add a CA to the tunnel. If the tunnel already has one, it must be revoked and the tunnel's CAs checked before either own-certificate procedure starts.

**A request to add a CA.** The engineer adds a new CA to the tunnel together with you. Under "Your own CA", the request comes as soon as the CA exists. Under "Your own server certificate", it comes later: after the server certificate is issued and before it's checked.

**No request at all.** Reuse skips that step. A CA made earlier for "Your own CA" can serve again, for instance across several clusters, if it's active on the tunnel and setup hasn't refused it. The engineer then works from its `ca.crt` and `ca.key`. For "Your own server certificate", an active CA made for that option is reused through `ca.crt`. The tunnel has two places for CAs, and each new CA occupies one.

**The domain.** A server certificate that the engineer issues is named from the domain on the tunnel's page, either as the wildcard `*.<your-tunnel-domain>` or as each route's hostname, like `docs.abc123.tunnel.anthropic.com`.